Reasoning that a summary needs no stock lookups, the developer of a warehouse inventory agent on `claude-fable-5-2` leaves the tool definitions out of the summarizing call and swaps in a shorter system prompt.

That shortcut breaks a condition of compaction with preserved thinking on the Claude API (beta, header `compact-2026-09-04`). The model checks earlier thinking blocks against the conversation that produced them. For thinking in kept turns (those following the compaction block) to stay valid, `system` and `tools` must match in three places: the requests that produced the thinking, the compaction request, and the requests that follow.

The exception is a tool marked `defer_loading: true` that nothing has referenced. A deferred pallet-audit tool that was never referenced falls under it, while the lookup tools do not. The developer should send the agent's usual `system` and `tools` on the compaction request too.